A trainer at a small marketing team is writing a one-page cheat sheet for new hires about an ad management add-on. She has already covered the functions that are grouped by platform and wants to be sure she hasn't missed the ones that fall outside that grouping.

In the Claude marketplace listing for the Opus Growth plugin, most tools pair a platform with create, edit or read, as in `google_ads_create`, `google_ads_edit` and `google_ads_read`. Besides those per-platform tools, the listing includes five others:

```
account_snapshot
fetch
ga4_link_google_ads
get_connection_status
get_report
```

GA4, which appears in `ga4_link_google_ads`, stands for Google Analytics 4. The listing gives these five tools by name only, so her cheat sheet can record the exact identifiers as written above.